Customer-managed encryption keys, abbreviated CMEK, are set up on Claude Platform on AWS in two parts. You create an AWS KMS key in your own AWS account, and you attach that key to a workspace. These steps are meant for organizations whose Claude Console sidebar shows **Account managed by AWS**. An organization that doesn't see that text follows a different procedure, named "Set up CMEK with AWS KMS".